**Putting your own page in front of the provider's sign-in**

Kwame's web-hosted tool posts to a gym's social media account. To get permission, it currently hands the assistant the provider's sign-in link directly, and he has realised that his code never sees who opens it.

His tool is a Model Context Protocol (MCP) server using URL mode elicitation, which sends the user to an external URL. For a web-accessible server performing a third-party authorization code flow, the 2026-07-28 MCP specification describes a common, non-normative anti-phishing pattern: point the elicitation at the server's own "connect URL" rather than at the third-party authorization endpoint.

```text
Elicitation URL:      https://mcp.example.com/connect?...
After the user check: https://example.com/authorize?...
```

The connect page must confirm that the visitor is the same user for whom the elicitation was generated. Only then does it send the user to the third-party authorization server, where a normal OAuth flow can be completed.